**Q: New to this. Our network picks proxies with a PAC file. Can Claude Desktop on 3P use it, and what if a fixed proxy is configured too?**

Yes. A PAC (proxy auto-config) file decides the proxy for each request, and you give the app its URL with `egressProxyPacUrl`, shown as Proxy auto-config (PAC) URL. The key is a string, available since version 1.44121.1, and you set it in an MDM profile or the local configuration file.

When `egressProxyUrl`, the fixed HTTP proxy, is also set, the PAC URL wins. Note the failure behavior: if the app can't fetch the PAC file, it connects directly. That differs from `egressProxyUrl`, where an unreachable proxy makes requests fail.